From a week of work down to 30 seconds is the time saving that Anthropic's case study gives for one monthly reporting spreadsheet at a Texas nonprofit. The two tools behind the change were Claude Fable and Claude in Excel. Assembling the spreadsheet had been the job of Data Analytics Manager Stephanie Arend at Montgomery County Food Bank.